# Message templates for linking errors that need someone else

Each template answers one error from linking a cloud account in Anthropic's Verification Portal. When writing to Anthropic, include your organization's name, the account's ID and the exact message.

**To Google Cloud organization admins.** Use it after a command reports "do not belong to a permitted customer" or "not in permitted organization". Both come from a domain-restricted sharing policy, which limits IAM grants to the organization's members.

> Please allow this project to grant a role to Anthropic's verifier service account, named in the attached command. I'll rerun the command once the change applies, which can take up to 15 minutes. If our policy can allow only whole organizations, tell me, and I'll ask our Anthropic account team for the ID to allow.

**To the account team, for "This subscription couldn't be linked".** This message appears after an Azure subscription's access was verified.

> The portal verified our Azure subscription but didn't link it. The subscription ID is below.

**To the account team or Anthropic support, for "This account is already linked somewhere else".** Before sending, see whether another of your organizations holds the link. A retry won't help, since an account is linked in just one place at a time.

> We'd like to move this account to the organization named below.

**For "Account limit reached".** The organization has the most accounts it can link on the selected cloud, so ask the account team or Anthropic support about linking more. If the message came on clicking **Next** while you were granting access again to a linked account, write to Anthropic support:

> The portal reports the account limit, but this account is already linked.